**Hold a non-urgent question until the agent pauses**

A user asks something while Claude is busy editing files and a long job runs in the background on the Messages API. Forwarded right then, the question often gets no reply that you can see: the recommended instruction to reply belongs in the answer to a `wait` call, and none is pending. If the question can sit, queue it until Claude ends its turn or makes `wait` its only call. A related limit of async tools is that what Claude says ahead of a `wait` call may not come through as a `text` block.